**Q: Am I right that with the MeisterTask integration, action items from a meeting end up as assigned tasks without me entering each one?**

Yes, that matches what MeisterTask states in its Claude marketplace listing. With the MeisterTask MCP server authorized (this is the server that connects a MeisterTask workspace to an AI assistant), the assistant can capture meeting notes as MeisterTask Notes, "automatically turning action items into assigned tasks." The Notes capability goes further than meetings. The listing also says the assistant can read and edit Notes, with the purpose of keeping a team's documentation up to date as work progresses.